# How to Reach a First Stable Join with the Zoom Meeting SDK for Web

These steps follow the Meeting SDK Web preflight runbook in the partner-built Zoom plugin for Claude (anthropics/knowledge-work-plugins repository).

**Step 1: Settle the surface.** Verify that you are building a Meeting SDK embed for Web. An app that uses nothing more than a REST `join_url` is not on that path. If you work on a wrapper platform (the runbook names Web, React Native and Electron), plan for extra runtime and bridge checks.

**Step 2: Start with the default UI.** Pick the default, full user interface first. A custom UI comes later, once joining or starting a meeting is stable.

**Step 3: Gather the credentials.** The runbook lists these as required:

- The Client ID and Secret of your Meeting SDK app.
- A Meeting SDK signature/JWT, generated by your backend.
- The meeting identifiers, namely `meetingNumber` and the password.
- A ZAK, the additional credential for flows in which a host starts the meeting, when it is needed.

**Step 4: Run the lifecycle in sequence.** Four stages follow one another:

1. Initialize the SDK and register your event handlers.
2. Authenticate the SDK session or token.
3. Join or start the meeting or webinar, supplying credentials that suit the user's role.
4. Handle in-meeting events along with updates to network and media state.

In this order, handler registration belongs to the first stage, ahead of authentication, and authentication comes before any join or start. The third stage is where the role matters, since the runbook ties the ZAK to host start flows.